**Where Claude Code looks for managed settings on Windows**

Anyone keeping Claude Code managed settings on Windows was given notice in version 2.0.58 that one of two directories was on its way out. Support for `C:\ProgramData\ClaudeCode` was to be removed in a future version, Anthropic's changelog said. From that release, managed settings favored a different path whenever it was present on the machine, namely `C:\Program Files\ClaudeCode`.